**I'm new to the Claude platform's organization Analytics API, and my manager wants to know how many tokens each person used last month. Is there an endpoint for that?**

There is. Get Per-User Token Usage, part of the beta organization Analytics API on the Claude platform, returns token usage for each user across a date range:

```
GET /v1/organizations/analytics/user_usage_report
```

Note that Anthropic marks this endpoint Legacy. Avoid mixing it up with List User Activity at `GET /v1/organizations/analytics/users`. That endpoint gives per-user activity for a given day with cursor-based pagination, while `user_usage_report` gives per-user token usage spanning a range of dates.